Thinking blocks follow a special rule in Claude prompt caching. The `cache_control` marker cannot cache one directly. They can still end up in the cache alongside other content when they sit in previous assistant turns of the conversation. This indirect caching has a counting consequence: once such thinking blocks are read from the cache, they count as input tokens for the Claude API request that reads them.